**A filter built from a hand-kept list**

Mei, a contractor maintaining a reporting script, narrows a cost query to a few offices by pasting identifiers from a spreadsheet she inherited. The call fails with a 400 error and the message `organization_ids[] may only contain this tenant's organizations`.

Her script uses a tenant usage key, the beta Claude for Government key that reads usage and estimated cost across a tenant's organizations through the Analytics API. The `organization_ids[]` parameter reads only the organizations it names, up to 100, and the fix is to take the values from the `id` fields in a response's `organizations` list. Each entry there pairs an `id` with a `name`, as in this shortened one:

```json
"organizations": [
  {
    "id": "org_00000000-0000-0000-0000-000000000000",
    "name": "Field Services"
  }
]
```

Mei finds her offices by `name` and sends their `id` values, for example `organization_ids[]=org_00000000-0000-0000-0000-000000000000`.